No citation suggested in an AI-scaffolded clinic memo is meant to be relied on or to reach client work until two things are checked: that it is accurate and that it is still good law. Westlaw, CourtListener or the clinic's own research platform is where the student runs that check, and the supervisor is told about any citation left unverified. These requirements come from the cite-verification notice in the `/legal-clinic:memo` output (legal-clinic plugin, Anthropic's claude-for-legal GitHub repository), which treats suggested rules, cases and statutes as AI-generated and unverified.